An approval prompt in Claude that lacks **Always allow**, combined with Claude having only an empty object schema for the tool, is what an MCP App developer gets from an oversized or overly deep schema. The ceilings are 64 KiB, measured as JSON, and 32 levels of nesting. They apply to each app tool, meaning each tool registered in the app's view, and the field to trim or flatten is that tool's `inputSchema`.